**Security posture from the Compliance API shows `comments_status: "not_permitted"`, and I can't see who attested to anything. What's missing?**

Your API key lacks the needed scope. On `GET /v1/compliance/organizations/{organization_id}/security_posture`, the `comments_status` field says whether attestation comments were read, and `not_permitted` means that the key holds neither `read:compliance_user_data` nor `read:org_audit`.

Two fields go blank in that case. Every attestation's `comment` is null, and so is every `attested_by`, the object that identifies who made the attestation. Those nulls reflect the key's permissions, so they don't show that comments or attesters are absent. The status applies only when both scopes are missing, so a key that holds either one does not meet the `not_permitted` condition.